Everything looks switched on, yet Darnell's test still fails. He maintains an LLM gateway for a game studio and is testing Claude Code with `claude --permission-mode auto`. The **Auto mode server** row in `/status` says `Enabled` before his first prompt and `Enabled` after Claude replies, but the session prints `auto mode's check had no usable answer`.

This message and `gave no verdict` call for the same investigation of auto mode's server-side checks, in a set order. Darnell first looks for timeouts or buffering in the gateway that cut responses short. After that, he checks anything that rewrites the response body. The gateway isn't the only possible cause: something outside it, such as a Claude Code hook, can also be responsible. He restarts Claude Code after each change and repeats the test.